**I've been assuming that a Cowork project's memory is sealed off from everything else I do in Claude. Correct?**

Only partly. What Claude learns in one Claude Cowork project doesn't carry over to other projects. A project does, however, share memory with your chats outside of projects.

If you want a project's memory kept separate, open that project's page, find Memory, and turn off "Use account memory." For example, someone writing a novel in a Cowork project could turn the setting off on that project's page so that its memory stays apart from their everyday chats. This applies to classic projects in Cowork.